Site reliability engineer Omar is validating data pulled from his company's Terraform state for Slack channels that use Claude Tag. His check expects every channel identifier to start with `C`, and it rejects values that look quite different.

The cause is that `sources` in the `anthropic_beta_claude_tag_slack_channel` resource, part of Anthropic's public beta Terraform provider, uses two kinds of identifiers. This read-only attribute reports the settings level each setting comes from. The `slack_channel` and `slack_parent_channel` levels hold `slack_channel_id`, prefixed `slch_`, and the `slack_workspace` level holds `slack_workspace_id`, prefixed `slws_`. Slack's own identifiers appear inside `slack_grid_channel.slack`: `channel_id` starts with `C` or `G`, and `workspace_id` starts with `T`.

```
slack_channel.slack_channel_id           slch_
slack_parent_channel.slack_channel_id    slch_
slack_workspace.slack_workspace_id       slws_
slack_grid_channel.slack.channel_id      C or G
slack_grid_channel.slack.workspace_id    T
```

Omar replaces his single rule with a prefix check per field.